**Loud and quiet breakage: four Claude Platform changes from December 2026**

A platform change can announce itself with an error, or it can let code keep running on wrong assumptions. Four changes from December 15 and 16, 2026 show both kinds.

The Anthropic Terraform provider release reported on December 15 could break either way. It turned some arguments and attributes into objects. A configuration that sets one of them as a string fails loudly, because `terraform plan` stops. A configuration that compares one with a string gets no error, and Terraform can then change, destroy, or create resources. The provider's changelog has the full list and the steps.

Claude Managed Agents supplied a loud change on the same day. The Claude API started to reject more calls from cloud sandboxes with `limited` network access, for example calls that carry another organization's API key or token. Because the errors reach sandboxes in stages, one sandbox that still succeeds doesn't show that a call is unaffected.

Two changes on December 16 moved or shortened recorded data. API tracing, which exports OpenTelemetry spans (records of individual operations), began to cover compactions in Managed Agents sessions. With that change, a compaction's model and token usage moved onto the spans for its model requests. Any query that reads those values from the `anthropic.compaction` span has to be updated.

The Compliance API Activity Feed also began to store less of each telemetry destination URL. Its `platform_telemetry_destination_created` and `platform_telemetry_destination_updated` activities started recording only the scheme, the host, and any port, as in `https://collector.example.com`. Activities recorded earlier keep the whole URL, so a report that spans the change sees both forms.